**Q: Can anyone in a Claude Console organization add `--admin` to their `ant` login? And how much more reach does that session have?**

Only a person with the admin role in the organization can sign in with the `org:admin` scope. That person also needs the latest version of the `ant` CLI. Compare `ant --version` with the newest release at https://github.com/anthropics/anthropic-cli/releases before trying.

The reach is much wider than a normal session's. A usual sign-in works in a single workspace. An admin sign-in, made with the command below, can change things across the whole organization:

```bash
ant auth login --profile admin --admin
```

It also makes `admin` the active profile for your other shells, so switch back once the administrative work is finished.